Before a three-week holiday, a data engineer named Farah wondered whether leaving her coordinated Claude work in place would quietly eat her allowance, and she considered deleting it to be safe.

Her work lives in Projects, the Claude Code public beta where Claude runs tasks as threads from one conversation. An idle project uses the plan only when something wakes it. Examples are a scheduled task, a watched pull request, or a thread waiting on a usage limit, which by default continues when the limit resets. Farah checked for those three. Deleting a project can't be undone, whereas **Pause** in **Project settings > Advanced** interrupts running cloud threads and blocks new threads, scheduled task runs, and messages until she resumes.